**Q: Which port should `mail.port` be on a self-hosted Claude Managed Agents server? I copied the number from my mail app and the server log complained about "the first byte".**

Use `587`. The number that you copied was 465, and the full message reads:

```text
mail.port: 465 is a port for TLS from the first byte
```

A self-hosted Managed Agents server reports this as a settings error, both in the server log and in the output of the `check-mail` command. Change `mail.port` from `465` to `587`, then restart the server. The mail server also has to offer STARTTLS on the port that you pick. If it doesn't, the log shows a different message, `the server does not offer the upgrade`.